**April 2025: synchronous Confluence body conversion removed**

In April 2025 the synchronous `/contentbody/convert/{to}` endpoint was removed from Confluence Cloud, as the confluence plugin's API reference in Anthropic's claude-tag-plugins repository notes. Changing a body from one format to another is now done asynchronously, the only remaining form. The caller posts the input format name in `representation` and the content in `value`, and gets back `{"asyncId":"..."}`. The v1 call that does this is `POST /rest/api/contentbody/convert/async/{to}`, with the desired output format in place of `{to}`.